**Handlebars variables in prompt generator templates**

Handlebars notation is the format used for variables, the input fields for custom data, in templates from the Anthropic Console prompt generator, announced on May 20, 2024. A variable name appears in double curly braces:

```
{{CODE}}
```

Variables let a template serve as an evaluation tool. With a content moderation template, for example, a developer can upload a content policy and a range of different chat transcripts to see how Claude behaves, and so check that the application responds appropriately across a variety of situations.